Hana, a student building her first video app for a coursework demo, clicks her join button and nothing visible happens. She cannot tell whether setup broke or the attempt to enter the meeting did.

The Zoom Meeting SDK Web Client View has a callback-based API. According to the Zoom plugin's Client View skill, `ZoomMtg.init()` and `ZoomMtg.join()` each accept a `success` function, called when that step succeeds, and an `error` function, called when it fails. Separate log messages in each show Hana which step went wrong. The skill's flow calls `join()` inside the `success` callback of `init()`:

```javascript
ZoomMtg.init({
  leaveUrl: '/meeting-ended',
  success: () => {
    ZoomMtg.join({
      signature: signature,
      meetingNumber: meetingNumber,
      userName: userName,
      passWord: passWord,
      success: (res) => console.log('Joined meeting'),
      error: (err) => console.error('Join failed:', err)
    });
  },
  error: (err) => console.error('Init failed:', err)
});
```